**`claude mcp add-json` with OAuth credentials and `--client-secret`**

`claude mcp add-json` can add an HTTP Model Context Protocol (MCP) server to Claude Code with pre-configured OAuth credentials. The JSON includes an `oauth` object, shown here with `clientId` set to your client ID and `callbackPort` set to `8080`, and the `--client-secret` flag follows the JSON on the command line:

```bash
claude mcp add-json my-server '{"type":"http","url":"https://mcp.example.com/mcp","oauth":{"clientId":"your-client-id","callbackPort":8080}}' --client-secret
```